**Saved chat links and the agency address**

A member who visits their agency's Claude for Government address in a browser lands on the web portal, and links saved earlier to individual chats no longer give access to them. The old sign-in page is gone too. These effects date from release 2026.11.02.1, which ended browser access to Claude for Government Web.